**Already have the `capp_` ID saved in config. Must I list all Claude Tag Bundles and filter to get that one?**

There's a direct call for that. With the Anthropic Python SDK, pass the ID to `retrieve` and you get back the single Bundle, the named set of access that Claude uses in Slack:

```python
client = anthropic.Anthropic()

bundle = client.beta.organization.claude_tag.bundles.retrieve(
    "capp_011CZkZjLP1cWxj5EtMmdgbq"
)

print(bundle.display_name)
```

Listing is what you use when the ID is still unknown. Because retrieving is a read, the Enterprise Admin API key in `ANTHROPIC_API_KEY` needs `read:claude_tag`. The Claude Tag API is in beta, and only Claude Enterprise organizations can use it.